Avoiding tool execution on a turn that has ended

A turn in a Claude API tool loop can end for reasons that do not call for running tools; `max_tokens` is one such `stop_reason`. With the Python SDK's streaming beta tool runner, only `tool_use` and `pause_turn` mark a turn that continues, and every other value means the caller should leave the loop immediately. The call to hold back is the one that runs the tools, `runner.generate_tool_call_response()`.

```python
runner = client.beta.messages.tool_runner(..., stream=True)
for stream in runner:
    if stream.get_final_message().stop_reason in ("tool_use", "pause_turn"):
        tool_turn = runner.generate_tool_call_response()
    else:
        break
```